`open_runs` (TypeScript: `openRuns`) and `event.stop_reason.type` are tested together in the completion check of a Claude Managed Agents (beta) client that follows dynamic workflow runs. The set holds the IDs of runs that have started and not yet ended. The check sits in the `session.status_idle` branch, and both halves must be true on that same event.

Python:

```python
if not open_runs and event.stop_reason.type == "end_turn":
    break
```

TypeScript, where `loop` labels the `for await` statement:

```typescript
if (openRuns.size === 0 && event.stop_reason.type === "end_turn") break loop;
```